# Troubleshooting: AWS returns 403 to Claude through a federated role

**Applies to:** Claude Tag, with an AWS role connected through federated agent access.

**Symptom.** Claude reports a 403 in the thread. The body is AWS's own error, and the reason does not begin with "request blocked".

**Diagnosis.** The token exchange succeeded. Claude called the AWS API with the exchanged credential, and the API declined the call. Of the three typical reasons for this kind of 403 (a missing IAM permission, a Google API that needs its own OAuth scope, and a VPC Service Controls perimeter), the last two concern Google APIs, so start with the permission.

**Fix when the permission is missing.** Grant the IAM permission to the AWS role, then ask Claude to try again. AWS applies the new permission without a new sign-in.

**When the role already has the permission,** look at three other causes:

1. **Revoked sessions.** Once a role's sessions have been revoked, AWS denies Claude's requests until Claude signs in again. Claude does this itself, within about five minutes, if AWS keeps answering requests with 403.
2. **A different AWS policy.** A bucket policy, a permissions boundary, or a service control policy can deny an action that the role's permissions allow. Check each of them.
3. **No token on the request.** Claude's requests may be reaching AWS with no token, in which case AWS refuses them because they carry no valid credentials.

If the fix involves changing the connection, that is done on the **Federated agent access** page under **Claude Tag** in the admin settings sidebar, by an organization Owner or an admin with full Claude Tag management permission.